**Why plain-text helpers need updating before a Claude tool loop**

Helper code that treats every message as a plain string is not ready for tool use with Claude on Google Cloud's Vertex AI. The order of work is to refactor those helpers first and build the conversation loop, which repeats until Claude stops requesting tools, afterward. The reason lies in how tool-enabled responses are built: written text and a request to run a function can arrive together in the same message. Such a response carries multiple blocks, a mix of text blocks and tool use blocks.